# Worked example: a last name and an age checkbox

Suppose Claude, following FORMS.md from the pdf skill of the research-agent demo in anthropics/claude-agent-sdk-demos, has to enter a last name and tick a box confirming that the user is 18 or over.

The first move is the required check, run from the directory holding FORMS.md:

```
python scripts/check_fillable_fields <file.pdf>
```

Here the form has fillable fields, so the "Fillable fields" instructions apply. A form without them would lead to the "Non-fillable fields" instructions.

Next, `extract_form_field_info.py` writes field_info.json. In that file a checkbox carries `checked_value` and `unchecked_value`, a radio group lists `radio_options` (each a `value` plus the `rect` of its button), and a multiple choice field lists `choice_options` (each a `value` plus display `text`). After examining the page images to learn each field's purpose, Claude writes `field_values.json`:

```json
[
  {
    "field_id": "last_name",
    "description": "The user's last name",
    "page": 1,
    "value": "Simpson"
  },
  {
    "field_id": "Checkbox12",
    "description": "Checkbox to be checked if the user is 18 or over",
    "page": 1,
    "value": "/On"
  }
]
```

Both IDs must match what the extraction script reported, and both page numbers must agree with field_info.json. "/On" stands for this checkbox's `checked_value`. Had the field been a radio group, the value would be one of those listed in `radio_options`.

The last command creates the completed document:

```
python scripts/fill_fillable_fields.py <input pdf> <field_values.json> <output pdf>
```

Because this script checks that the IDs and values are valid, it may print error messages. FORMS.md says to correct the appropriate fields and try again.